**Handle expiry in MCP tool descriptions**

The description of the tool that returns a handle is the place to state a time limit on an MCP (Model Context Protocol) server. A handle is the ID that the server gives Claude for a new record, such as a cart or an event. If the server deletes unfinished records after a set time, writing that limit into this description lets Claude tell people how long they have. The rule applies only to servers whose handles expire.